**Which Didit MCP tools deal with cases? I need the exact names.**

The Claude marketplace page for Didit lists six case tools for the Didit MCP server, the server that gives Claude access to Didit's identity and fraud stack. Each one begins with the prefix `didit_case_`:

```
didit_case_create
didit_case_get
didit_case_list
didit_case_manage
didit_case_search
didit_case_statistics
```

Cases are one of the three areas across which, according to Didit's listing, users can run investigations. The other two are blocklists and review queues.